**Q: The Claude in Office Python bootstrap reference server is running locally and I have a dev token in `$TOKEN`. What request do I send to test it?**

Call `http://127.0.0.1:8080/bootstrap` with curl and two headers. `Authorization: Bearer $TOKEN` carries the fake token minted by `mint_dev_token.py`. `X-Claude-User-Agent` is the header the Office add-in sends, and the example in the anthropics/financial-services README uses `claude-word/1.0.0`.

```bash
curl -H "Authorization: Bearer $TOKEN" \
     -H "X-Claude-User-Agent: claude-word/1.0.0" \
     http://127.0.0.1:8080/bootstrap
```

The server parses the Office host from `X-Claude-User-Agent`, which matters for rules scoped to Word, Excel or PowerPoint. The endpoint validates the token and returns the caller's `skills` and `mcp_servers` according to the first matching rule.